**Q: Two date errors in one afternoon**

So first the Claude Compliance API complained about an "invalid character in year", then I fixed that and the local session list complained about timezones. What format makes both go away?

**A:** RFC 3339 with an explicit UTC offset: `2024-03-01T00:00:00Z` or `2024-03-01T00:00:00+00:00`. You hit two separate 400 `invalid_request_error` checks. The first fires when a `created_at.*` or `updated_at.*` value can't be parsed as a date or timestamp:

```text
created_at.gte: Input should be a valid datetime or date, invalid character in year
```

The second is the local session list rejecting a timestamp that has no offset:

```text
created_at.gte: Input should have timezone info
```

Ending a UTC timestamp with `Z` or `+00:00` supplies the offset.